**My news digest bot needs sources for every claim. Which Claude API feature fits?**

*I was about to wire up my own search backend in Python.*

Try the web search tool first. It lets Claude search the web and cite the results it finds, which covers both halves of your problem. Web search is a server tool, meaning the Claude API runs the searches itself and you don't send back a `tool_result` for them. With the Python SDK:

```python
client = anthropic.Anthropic()

response = client.messages.create(
    model="claude-opus-5-6",
    max_tokens=4096,
    messages=[{"role": "user", "content": "Summarize recent battery research news"}],
    tools=[{"type": "web_search_20250305", "name": "web_search", "max_uses": 10}],
)
```

Check `response.stop_reason` afterward. On a long-running turn, the API might pause its server-side loop and return `pause_turn`. You continue by sending another request that includes the paused content as an assistant message.